**Q: We're putting Claude apps gateway on AWS with ECS Fargate. Which inbound ports do I actually have to open?**

Three, each on its own security group. Anthropic's worked AWS example for Claude apps gateway chains the groups along the traffic path and permits no other inbound traffic:

- `claude-gateway-alb`: TCP 443 from your corporate network's CIDR to the internal Application Load Balancer.
- `claude-gateway-svc`: TCP 8080 from the load balancer to the gateway.
- `claude-gateway-db`: TCP 5432 from the gateway to the Amazon RDS Postgres database.

Developers therefore reach only the load balancer, and the database accepts connections only from the gateway. The example shows how the pieces fit on customer-managed infrastructure and is not a supported production deployment, so adapt it to your environment.